**Q: Am I right that the `bash` and `edit` tool configs have the same shape when read through `anthropic_beta_agents`, just an on/off flag and a permission policy?**

Yes. Under `items.tools.agent_toolset_20260401.configs` in the Anthropic Terraform provider's `anthropic_beta_agents` data source, `bash` and `edit` each have two read-only attributes. The first is `enabled`, a Boolean. The second is `permission_policy`, of type Attributes, described as "Permission policy for tool execution." That policy in turn contains the nested attributes `always_allow`, `always_ask` and `auto`. Here `enabled` is a plain Boolean, unlike the `enabled` under `items.multiagent.multiagent_20261001.workflows`, which is an Attributes value paired with `disabled`. The provider is public beta software and may have breaking changes.